**Stopping scheduled runs, temporarily or for good**

A scheduled agent in Claude Managed Agents (beta) gets its runs from a deployment, and two controls prevent the schedule from starting more. If you want no new scheduled runs but still need to start runs by hand, pause the deployment. If the schedule should end and never return, archive the deployment. Whichever you choose, any session that had started beforehand continues to run.